Every month a client sends Omar, a freelance bookkeeper, an Excel workbook. He opens it in Google Sheets as usual, but the Claude entry he uses in his other spreadsheets is gone from the Extensions menu.

The file type is the cause. Claude for Google Workspace, in beta for Pro, Max, Ultra, Team, and Enterprise plans, works only in Google Docs, Sheets, and Slides files. Google doesn't support extensions in Word, Excel, or PowerPoint files, even when they are opened in Google's editors, so Claude won't appear there. Omar converts the workbook first with File > Save as Google Sheets, then opens Claude in the new file through Extensions > Claude > "Open Claude". A Word file needs File > Save as Google Docs, and a PowerPoint file needs File > Save as Google Slides.